**When my script and a person in Slack both change the same Claude Tag value, who wins?**

Whoever goes last, provided the person's change is permitted. The Claude Tag API (beta, Claude Enterprise organizations only) gives API-set values no precedence of their own, so the answer depends on read-only mode, which makes claude.ai and Slack refuse certain manual changes.

With the mode on, a refused change never takes effect, but an allowed one replaces your API value if it comes later. Reply mode (`reply_mode`) is an example of a setting that people can still overwrite.

With the mode off, nothing is held back: people can replace any Claude Tag setting and any Bundle attachment that your script put in place.